# How to connect Claude for Government to agency systems

A connector lets Claude reach a system that your agency runs. These steps are for tenant administrators and organization owners working in the admin portal.

1. **Open the category.** On the **Config** page, choose Integrations in the sidebar. It holds the tool and connector cards along with related settings for connectors, plugins, and Claude's tools.

2. **Define the agency's connectors.** The **Connectors** setting is empty at first. Define each connector a single time, then apply it to whichever products should have it. The setting applies to all products.

3. **Set up Microsoft 365 if members need it.** Enter a **Tenant ID** and a **Client ID** for the **Microsoft 365** connector, which remains off until you do. Members can then reach SharePoint, OneDrive, Outlook, Teams, and other agency Microsoft 365 content from Claude Desktop, and each person signs in with their own Microsoft account. This connector is not the Claude for Microsoft 365 add-in.

4. **Decide what else Claude Code may use.** On the **Connectors** card, **Member-added connectors** covers connectors beyond web search and the ones you added. Keep **None**, the default, or pick **Only these** and fill in **Allowed connectors**, or pick **Any connector**. The setting applies to Claude Code and to Claude Desktop 2.2553.0 or later. It has no effect until your agency has the **Claude Code** section on the **Config** page.

5. **Decide on local servers in Claude Desktop.** **Let members add their own connectors** is a separate switch that starts off. Turning it on lets members add local MCP servers under **Settings**, then **Developer**. While it stays off, Claude Desktop ignores any connectors that members already added there.